A pub-quiz generator built on Claude prints question sheets on Monday and regenerates them on quiz night from the very same request. Sometimes the second version is worded differently. The developer has already turned randomness all the way down and now proposes moving to a cloud provider in the hope of getting exact repeats.

The move wouldn't remove the variation. Temperature, the parameter that controls the randomness of a model's predictions, gives more deterministic output at lower values, but results are not fully deterministic even at 0. Identical inputs might produce different outputs across API calls. This non-determinism applies to Anthropic's first-party inference service and equally to inference through third-party cloud providers. Since a repeated call to Claude can't be relied on to return the same text, the generator should keep Monday's output and reuse it on quiz night.